**A colleague says we should sort out governance and compliance near the start of our AI program instead of bolting it on once things are running. Does Anthropic back that up?**

It does. Anthropic's Enterprise AI Transformation Guide states: "The earlier you prioritize governance and compliance, the more successful your AI transformation will be in the long-term." The guide places this advice in its first step, "Lay the foundation," alongside setting strategy and aligning leadership. Governance, as the guide describes it, is a framework of policies that enables innovation while managing risk, with critical components that include access controls, usage guidelines, quality standards and compliance protocols.